Name, path, content, and date range are the four criteria by which an AI assistant can look for items stored in a Kiteworks instance, and the lookup covers folders as well as files. This capability is the Search feature of the Kiteworks MCP Server, a plugin in the Claude marketplace that reaches Kiteworks by way of the Model Context Protocol (MCP).